**Q: So if a pattern can't be written as SQL, or there's no public rule to point to, the fraud-detection skill just throws it away?**

Not if it is a real recurring pattern. In the propose-detectors step of the fraud-detection skill in anthropics/healthcare, a candidate that fails gate 1 (determinism, meaning it is expressible as a SQL predicate with no LLM needed) or gate 2 (citation, meaning it names a public rule or table) can't become a deterministic detector. When such a candidate is nonetheless real and recurring, it becomes an adjudicate-time check instead. That is a markdown file in `$CLAUDE_HEALTHCARE_DATA/fraud-detection/checks/`, a directory that the skill's adjudicate and synthesize prompts read.